**I learned on Claude Opus 5.5 that keep-alive loses when every turn has a pause. Moving to Claude Fable 5.2 now. Same lesson?**

It doesn't carry over. On Fable 5.2, keep-alive requests that hold the 5-minute prompt cache open measured about 4.5% to 19% cheaper than the 1-hour cache, both with 10% of turns paused and with a 6-minute pause ahead of every turn. The 1-hour cache won only when a 45-minute pause preceded every turn, by about $0.12 USD on a session of 5 bug reports.

For Claude Fable 5.1 and Fable 5.2, whose cache reads cost 0.025x the input price, keep the 5-minute cache warm when pauses last minutes. Pick the 1-hour duration when pauses approach an hour and few exceed it.